Nadia sells outdoor gear wholesale and has only a CSV export of her sales. She would like something her regional reps can click through, and she wonders what she would get back if she handed the raw rows to Claude.

The README for Anthropic's Data Analyst plugin (anthropics/knowledge-work-plugins) illustrates this case with its `/build-dashboard` command. In the example, the user writes:

```
/build-dashboard Create a sales dashboard with monthly revenue, top products,
     and regional breakdown. Here's the data: [pastes CSV]
```

The illustrated workflow then has four steps. Claude generates a self-contained HTML file, includes interactive Chart.js visualizations, adds dropdown filters for region and time period, and opens the file in the browser for review. The data in this example is pasted in, which matches Nadia's position with nothing but an export.